When a science lesson is split into tiers, students working below grade level still need to struggle productively as they make sense of what they observe. Support should help them get through the inquiry, and it should not become a detour that takes them out of the investigation. Anthropic writes this requirement into rule R4, "Below-level scaffolds," in the science reference file of the `k12-lesson-differentiation` skill, part of the anthropics/k12-teacher-skills repository on GitHub.